**Q: My manager wants "before" numbers on how much of Claude's reasoning our agent loses. I was going to report failed requests. Good enough?**

Count conversations instead, because one stale `thinking` block fails on every later request that replays it. For Claude API models with preserved thinking (Claude Fable 5.2 and Claude Opus 5.5 and later, among others), a baseline has three numbers:

- the share of conversations with a break, where edited history invalidated thinking;
- the distribution of the first-break turn, such as median and range;
- how much of the test slice actually replayed thinking.

Then list each cause you find, such as truncation or a growing tool list, and rank the causes by the turns of reasoning each one loses.